**Can we make people pick a charge code before they start chatting with Claude outside a project?**

Claude Enterprise can prompt for one. An Owner sets the tag's Chats and sessions setting to "Required". You can require up to five tags this way, and each must use "Predefined values only", meaning users choose from your list. Claude then asks for a value before the first message of a new chat, Cowork task, or Claude Code session (version 2.1.345 or later in the terminal and VS Code), and when someone creates a routine. It doesn't ask in existing chats, or in projects, where work uses the project's tags. This is a prompt rather than a block, so some work can still go untagged.